**We're stuck on Java 8 for now. Do we have to upgrade to a recent JDK before we can use Claude from our code?**

No upgrade is needed for the main library. The Anthropic Java SDK requires Java 8 or later, so your runtime qualifies. The API calls are also identical on every supported JDK: a call such as `client.messages().create(params)` is written the same way on Java 8 as on JDK 25.

The impression that a newer JDK is mandatory may come from Anthropic's examples, which are JDK 25 compact source files and print with `IO.println()`. That is only how the samples are written. On Java 8, use `System.out.println(...)` and a regular class with `public static void main(String[] args)`.